**Q: I run a connector that links our service to Claude. People who don't have an account with us yet need one before it's useful. Can they register during the connection step?**

They can if the connector you manage is a Verified connector. In that case, people can create an account with you while they connect it to Claude. This relies on Sign in with Claude, the beta feature that lets people sign up for your app with their Claude account.

To set it up, open the OAuth app you use for Sign in with Claude in the Claude Console and go to **Settings > Connectors**. That is where you link the connector and test sign-up.